Why might an agent start calling the wrong tool as its library grows? One cause is size: beyond 30–50 available tools, Claude's tool selection degrades. The remedy is to narrow what Claude sees at any moment to the tools relevant to the request, while the remainder of the catalog stays discoverable. That approach holds accuracy up across thousands of tools, and Claude Platform offers it for Claude 4.5 and later models as the tool search tool.